Recorded tasks are the starting data for sizing any limit on Claude API tasks, whether it counts tokens, calls or seconds. First count how many of them the proposed limit would have ended, and how many of those ended tasks were answered right. Set the limit above what healthy tasks need. Then check the eval, the application's quality test, because pressure to finish can cost quality and a stop that fires costs an answer.